Checking which manifest version a plugin's newest upload carries needs no version ID in advance. Passing `latest` selects whatever `latest_version_id` points to when the call is made, while a version ID selects that exact version. With an Enterprise Admin API key holding `read:plugins`, a Claude Enterprise organization makes this Plugins API lookup at `GET /v1/organizations/plugins/{plugin_id}/versions/{version}`, which the Python SDK exposes as `versions.retrieve`:

```python
client = anthropic.Anthropic()

newest = client.organization.plugins.versions.retrieve(
    "latest", plugin_id="plugin_01Hq3vX8kZcN2mB7pR4tY9wL"
)
print(newest.id, newest.manifest_version)
```